Before granting a key access to organization metadata in Claude's Compliance API, check what else comes with it. The same permission lets the key call the Admin API for plugins and plugin marketplaces, down to the personal plugins of members and the files in them, and, in beta, for connectors and the connector requests that members make. Members are identifiable in those results through user IDs and sometimes names and email addresses. The Compliance Access Key scope in question is `read:compliance_org_data`.